**Q: I'm new to Claude and can't get into my account. All it says is "There was an error logging you in," which tells me nothing. Where do I start?**

For a generic Claude login error like that one, there are three things to try. First, make sure you aren't connected to a VPN when you access Claude. Second, disable any browser extensions that are currently active. Third, clear your browser's cache and cookies. If the error still appears after those steps, look at Claude's status page, status.claude.com, to see whether there is an active incident.